A Sentry organization that enforces SSO, or applies a similar identity policy, can refuse a user-bound token on each API call. The Sentry triage Managed Agents quickstart's README explains why: the token belongs to the person who approved it and carries that person's SSO link, 2FA and membership standing. Tokens of this kind come from the OAuth flow of Sentry's hosted MCP server, and they are the only meaning that server gives to the `Bearer` scheme.